`session.usage` is a Claude Managed Agents event holding a snapshot of a session's cumulative usage and its tracked list cost. Its position is fixed when a session pauses at its budget cap: it always comes immediately before the `session.status_idle` event that has `stop_reason: budget_reached`. A stream reader therefore already holds the final cost of the work that hit the cap once the idle event shows up.